A newsroom's publishing tool should launch a coding helper many times a week with the same setup. The developer's first draft tries to start a run directly, with nothing defined beforehand.

Claude Managed Agents works in two steps. First comes the agent, a reusable and versioned object that carries the name, model, system prompt and tools. In Go it is made with `client.Beta.Agents.New`:

```go
agent, err := client.Beta.Agents.New(ctx, anthropic.BetaAgentNewParams{
    Name:   "Newsroom Helper",
    Model:  anthropic.BetaManagedAgentsModelConfigParams{ID: "claude-opus-5-6"},
    System: anthropic.String("You are a helpful coding assistant."),
})
if err != nil {
    panic(err)
}
```

Only afterwards can `client.Beta.Sessions.New` be called, because a session refers to an agent that already exists. The developer stores `agent.ID` and passes it to every later session. In production, the create call belongs in setup and stays out of the request path.